Before managing a Claude organization from a terminal, an admin opens a shell dedicated to that job, because the setup for the `ant` CLI rewrites environment variables. The setup also has an effect outside that shell: the `admin` profile (a stored sign-in) turns into the active profile everywhere. Recording the current one, shown with an asterisk, lets you return to it afterward. The API key is then cleared, the admin sign-in runs, and its access token lands in `ANTHROPIC_AUTH_TOKEN`.

```bash
# Note the profile with the asterisk:
ant profile list

unset ANTHROPIC_API_KEY
ant auth login --profile admin --admin
export ANTHROPIC_AUTH_TOKEN=$(ant auth print-credentials \
  --profile admin --access-token)
```